A helper in a sailing school's lesson scheduler expects every enumerated value to be a Sorbet `T::Enum` object. Handed a service tier constant from the Anthropic Ruby SDK, it receives an ordinary symbol, and the developer suspects a bug.

The behavior is by design. The SDK does not depend on `sorbet-runtime`, so it cannot provide `T::Enum` instances. Its enum constants are "tagged symbols" instead: always primitives when the program runs, with an extra type that Sorbet can see.

```ruby
# :auto
puts(Anthropic::MessageCreateParams::ServiceTier::AUTO)

# Revealed type: `T.all(Anthropic::MessageCreateParams::ServiceTier, Symbol)`
T.reveal_type(Anthropic::MessageCreateParams::ServiceTier::AUTO)
```

The first line outputs the value of `:auto`. The second shows Sorbet's view, in which the constant is both a `ServiceTier` and a `Symbol`. The scheduler's helper should therefore treat these constants as symbols, and the developer can drop the `T::Enum` assumption for values that come from this gem.